Whether a failed validation check ends in denial is described in two different ways within one prior authorization skill. Its README says that default mode yields only APPROVE or PEND recommendations, never DENY. Its SKILL.md summary, however, maps provider verification, invalid codes and criteria NOT_MET to automatic DENY under STRICT policies, and maps insufficient evidence and missing policy to automatic PEND under LENIENT policies, with PEND as the fallback when a case is unclear. The governing rubric is `references/rubric.md` in `prior-auth-review-skill`, part of Anthropic's GitHub repository anthropics/healthcare.